**The Claude Agent SDK without tools**

The Claude Agent SDK runs no agentic loop, the repeated cycle of tool calls and results, when an agent has only a model and a system prompt. With nothing to call, the model answers once and is done. The SDK still does its other work: it manages the connection lifecycle, streaming and message parsing. Stage 0 of the Python guided demo in Anthropic's agent-sdk-workshop repository shows this case, using `claude-sonnet-4-6` with `mcp_servers={}` and `allowed_tools=[]`.